**Q: How do I stop Claude Tag from calling Google's MCP tools with our Google Cloud identity?**

Combine three controls, and apply them to every Google Cloud connection that applies in the Slack channel. The credential-minting block won't do this job, because it doesn't check which tool Claude calls at a Model Context Protocol (MCP) endpoint.

1. **IAM**: don't grant `mcp.tools.call` to the federated identity or its service account. Roles such as **MCP Tool User** (`roles/mcp.toolUser`), **Owner**, and **Editor** include that permission.
2. **Allowed hosts**: in the **Edit connection** dialog, list the host of each service Claude needs instead of `*.googleapis.com` or `www.googleapis.com`.
3. **Path prefixes**: in the same dialog, list the REST paths Claude needs on each host, with the API version, because an MCP endpoint can share a host with the service's REST API.